How the body absorbs, distributes, metabolizes and excretes a drug is written up by Claude, where the data are known, through bioavailability and Tmax, Vd and protein binding, CYP enzymes and metabolites, and t1/2 with renal or hepatic elimination. What the drug does in return, again if known, is described as dose-response, time course and target engagement. This pairing of pharmacokinetics and pharmacodynamics is the drug Pharmacology part of the clinical-trial-protocol skill in Anthropic's healthcare plugin.